# Worked Example: Choosing an Upgrade Target for the Anthropic Java SDK

A team runs Anthropic Java SDK 3.21.0 in several services and wants to move them all to one version. It has five requirements, and each maps to the release that added it.

**Requirement 1: webhook handlers should identify sessions by name.** Version 3.22.0 (2026-12-14) added named resource IDs such as `session_id` to webhook event data and deprecated `data.id`. The minimum so far is 3.22.0, and the handlers should stop reading `data.id`.

**Requirement 2: one service counts tokens through Amazon Bedrock.** Token counting on the Bedrock client came in 3.24.0 (2026-12-16). The IAM user and root user caller types for Amazon Bedrock came in 3.23.0, on the same date, so they are included. The minimum rises to 3.24.0.

**Requirement 3: another service calls `claude-opus-5-6` and `claude-sonnet-5-6`.** Both models were added in 3.26.0 (2026-12-21), which also brought the `schema_enforcement_failed` stop reason and thinking titles (beta). The minimum is now 3.26.0.

**Requirement 4: an internal tool works with Academy enrollments.** Support for them also arrived in 3.26.0, so nothing changes.

**Requirement 5: turns that stop early should be resumed by the client.** `BetaAutoResumeInterceptor` does this, and it was added in 3.27.0 (2026-12-22), alongside resuming a turn from its token in threads.

**Result.** The fifth requirement sets the target at 3.27.0. That version also added `schema_enforcement_failed` to the beta `stop_details` types, so the service from requirement 3 sees the value there if it reads beta messages.